**What should I settle before writing the first line of a Skill?**

*I've got the `SKILL.md` format down. Anything else that shapes the design early?*

Decide where the Skill will run. The exact runtime environment of an Agent Skill is set by the product surface, and two things change with it: network access and package installation. For the Claude API, plan for no network and pre-installed packages only. For Claude Code, you have full network access, and packages should be installed locally, because global installation is discouraged. For claude.ai, access may be full, partial or absent depending on user or admin settings. Design the scripts and instructions around your target's constraints. Remember also that custom Skills don't sync across surfaces, so each surface is managed separately.